To give counsel both the whole record and its highlights, one litigation timeline format starts with a table of every event, showing its date, description, significance tag, 🔒 privilege flag, and supporting file paths or Bates numbers. It then pulls out only the 🔴 Key entries and attaches a "Theory tie" line to each on why it matters to the case theory. What remains is a list of gaps, a legend for the inline markers, and a record of versions. This layout is the working chronology template of `/chronology` in the litigation-legal plugin of Anthropic's claude-for-legal repository.